How many network calls does it take to ask Claude about an uploaded tender document? A construction firm's bid-screening service, written in Rust, wraps every outside call in its own logging, and the developer wants to know where the wrappers go.

With the Files API in the Anthropic Rust SDK, the answer is two. The first call uploads the file and returns an object with an `id`. The second creates a message whose content block refers to that `id`. No beta header is needed.

```rust
let file = client.files().upload(upload).await?; // call 1

let question = MessageParam::user([
    DocumentBlockParam::from_file_id(&file.id).into(),
    ContentBlockParam::text("List the submission deadlines."),
]);
let params = MessageCreateParams::new("claude-opus-5-6", [question], 16000);
let reply = client.messages().create(params).await?; // call 2
```

The logging belongs around `upload` and `create`, in that order, because the message needs `file.id`.